**Anatomy of a file reference in the Claude Messages API**

Two questions settle how a file stored with the Claude Files API appears in a Messages request: which content block carries it, and where the ID sits inside that block. A content block is one typed item in a message's `content` array, and `file_id` is the unique identifier that the Files API assigns at upload.

The file's type answers the first question. PDFs (`application/pdf`) go in a `document` block for text analysis and document processing. Plain text (`text/plain`) goes in the same block for text analysis and processing. Pictures belong in an `image` block, meant for image analysis and visual tasks, and four MIME types qualify: `image/jpeg`, `image/png`, `image/gif` and `image/webp`. Datasets and other files, whose MIME type varies, travel in a `container_upload` block, which hands them to the code execution tool for data analysis and visualization.

The second question has two answers. In `document` and `image` blocks, the ID is wrapped in a `source` object whose own `type` is `file`:

```json
{"type": "image", "source": {"type": "file", "file_id": "file_011CPMxVD3fHLUhvTqtsQA5w"}}
```

```json
{"type": "document", "source": {"type": "file", "file_id": "file_011CNha8iCJcU1wXNR6q4V8w"}}
```

A `container_upload` block is flat. It has no `source`, and the ID sits directly beside the block's `type`:

```json
{"type": "container_upload", "file_id": "file_011CNha8iCJcU1wXNR6q4V8w"}
```

Referencing a `file_id` works on every model that supports the file type in question. Images are supported on all current Claude models, while model support for PDFs and for code execution file types should be checked separately.